# Version history: size and image errors in older Claude Code releases

Several size-related errors in Claude Code behaved differently in earlier versions. The history matters most for images: when an image error keeps coming back, update Claude Code, since older versions had faults that made these errors repeat.

**Before v2.1.166.** A pasted image could stay in the conversation, and the same error then returned on every subsequent message.

**Before v2.1.212.** A conversation with enough accumulated images failed on every turn with this text:

```text
Request too large (max 32MB). Double press esc to go back and try with a smaller file.
```

**Before v2.1.216.** When a conversation had grown past the model's context window, `/context` reported usage above 100% without any warning line on what that meant or how to recover. Later versions place a warning at the top of the output, such as `Context exceeds the 200k-token limit by 94k tokens — run /compact or /clear to continue.`

**Before v2.1.229.** Claude Code gave its attachment advice for every rejection under the 32MB request limit, including cases where compacting couldn't help.

**Before v2.1.299, image removal.** In a long conversation with many images, Claude Code could remove the most recently attached images instead of the one that was over the limit. Claude didn't see the new images, and the `was removed` line came back on every turn.

**Before v2.1.299, resizing.** In VS Code, the Desktop app, and the Agent SDK, images attached while Claude was working missed the resizing that other attached images get. They arrived at the API at original size, and long conversations hit repeated image errors as a result.